A contractor wiring up a billing dashboard for a Zoom distributor has a list of short paths such as `/commerce/orders`, but he doesn't know which address to send the requests to. The Zoom Commerce API reference in the partner-built Zoom plugin (GitHub repository anthropics/knowledge-work-plugins) gives the base URL as `https://api.zoom.us/v2`. Every endpoint that the reference lists has a path beginning with `/commerce/`, so a full address is the base URL followed by that path.

Getting all orders for a Zoom partner and getting all billing documents for a distributor or reseller look like this:

```
GET https://api.zoom.us/v2/commerce/orders
GET https://api.zoom.us/v2/commerce/billing_documents
```

For authentication details, the reference points to a separate file, `authentication.md`.